A brand protection manager at a sneaker label finds a stranger selling shoes with the label's mark. His company's policy is to hit hard and leave no room for bargaining, and he wonders what the demand letter will look like. If the practice profile of the ip-legal plugin, from Anthropic's claude-for-legal repository, sets `Default posture:` to aggressive, the cease-desist skill tells Claude to draft a firm letter in send mode. The deadline is short, often 7–14 days. The consequences are stated explicitly: litigation, statutory damages, fees and injunctive relief. The letter includes no settlement softening.

The skill reads this setting so that the letter matches the company's own enforcement stance and not a generic one. He runs `/ip-legal:cease-desist --send`, and the result is a draft for attorney review, with a gate before delivery.